**Get Federation Issuer and Update Federation Issuer**

Get Federation Issuer and Update Federation Issuer are two Claude API endpoints for workload identity federation that act on a single issuer, identified by `federation_issuer_id` in the path. The first retrieves the issuer with `GET`. The second updates it with `POST` to the same path.

```
GET /v1/organizations/federation_issuers/{federation_issuer_id}
POST /v1/organizations/federation_issuers/{federation_issuer_id}
```

An OAuth access token with the `org:admin` scope is required for both, and Admin API keys are not accepted.